**Attaching a workspace to a service account in the Claude API**

To give a service account an additional workspace through the Claude API, send a POST to the `workspaces` path under that account, with `{service_account_id}` replaced by the account's ID:

```
POST /v1/organizations/service_accounts/{service_account_id}/workspaces
```

Admin API keys do not work for this call. The credential it needs is an OAuth access token scoped to `org:admin`. In the organization endpoints, the operation goes by the name "Add Workspace To Service Account".